Gardeners send leaf photos and links to seed-catalog pages to a plant-care app all season. After the chat history is condensed, a user asks Claude to compare today's photo with the one from April, and the April photo is no longer in the conversation.

On-demand compaction, a Claude API beta (header `compact-2026-09-04`, select models), replaces older messages with a `compaction` block holding a text summary and a signature. Four kinds of content can't travel in that summary: images, documents, `container_upload` blocks, and fetched URLs. Whatever of these sat in the summarized messages is lost to later turns once the block takes their place.

The app has to supply such material again. For the comparison, it re-uploads the April photo in the new `user` turn. For the catalog pages, it restates the details that upcoming questions depend on.